**Sandbox call interception in MCP programmatic tool calling**

Programmatic tool calling, also called code mode, is a Model Context Protocol (MCP) client pattern in which the model writes a script instead of issuing tool calls one by one. While the script runs in a sandbox, each function call it makes is intercepted and sent through the host broker to the appropriate MCP server. Intermediate data moves between servers and never enters the model's context. In a TypeScript script that reads error logs and files tickets, only this summary line's output reaches the model:

```typescript
console.log(
  `Filed ${uniqueErrors.size} tickets from ${logs.entries.length} error logs`,
);
```